A civic-tech group tracks bills on a state legislature's website, where one index page lists every bill of the session. Their browser code returns the entire structure of that page in a single enormous result.

The browser use tool (`browser_toolset_20260801`) on the Claude API sets limits for this, and the executor (the group's code that runs each call) applies them, because the API doesn't. A `read_page` result, the accessibility tree as text, is capped at 50,000 characters and should say in the text that it was capped. A `find` result holds at most 20 matches.

The note matters: after a capped read, a supported model such as `claude-opus-5-5` narrows the next one. It lowers `depth` (default 15, minimum 1) or passes a `ref` to read a single element's subtree:

```json
{ "ref": "ref_2", "depth": 5 }
```